`Unable to read managed policy settings.`, the Claude Code startup error for a deployed managed settings source that can't be read, behaved differently before v2.1.285. In those versions, only sessions signed in with claude.ai or Claude Console credentials exited with it. A read that the operating system denied also produced the exit then, whereas later versions start the session without that source's policies in that case.